An application that needs Claude to control a whole desktop, rather than only a browser, can use the computer toolset in the Anthropic Python SDK. Developers adopt it by subclassing `BetaAbstractComputerToolset20260801` or that class's async twin. Because it is a runnable toolset, it must be part of the tool runner from the start: the runner returned by `client.beta.messages.tool_runner()` holds on to the toolsets it was created with, and `add_tools()` and `remove_tools()` do not work on them. For driving a real browser, the separate class is `BetaAbstractBrowserToolset20260801`.